**`effort`, `vim` and `agent` in the Claude Code status line JSON**

`effort`, `vim` and `agent` are three conditional objects in the JSON that a Claude Code status line script reads. `effort` is included only when the current model supports the reasoning effort parameter. `vim` is included only when vim mode is enabled. `agent` is included only when Claude Code runs with the `--agent` flag or with agent settings configured.

```json
"effort": { "level": "high" },
"vim": { "mode": "NORMAL" },
"agent": { "name": "security-reviewer" }
```